A wedding-planning app keeps its Claude API settings in a config file, and the developer wants one switch that says what class of handling each call may receive. Her draft lists three options: fast, normal and cheap.

The Messages API has a parameter for this choice, `service_tier`, which controls the service tiers a request may use. It accepts two values. `"auto"`, the default, uses Priority Tier capacity if available and otherwise falls back to the organization's other capacity. `"standard_only"` uses only standard tier capacity. Her switch therefore needs those two strings, and leaving the parameter out gives `"auto"`.

Service tiers are marked legacy. Priority Tier, in which the API prioritizes requests over all others, is open only to organizations with an existing capacity commitment, and those commitments can no longer be purchased.